A QA tester has been handed a finished pipeline over five city articles and must confirm that a simple factual question reaches the right place. She also needs to know where the answer text ends up.

In the Claude Cookbook recipe "Multi-document agents" (published March 2, 2024; LlamaIndex, Python, Claude Opus 5.5), `query_engine` is the top-level retriever over one ReAct agent per document. A query selects a specific agent, which then picks its `vector_tool` (specific context) or `summary_tool` (summarization) based on the question.

```python
from IPython.display import HTML, display

response = query_engine.query("What is the population of Toronto?")
display(HTML(f'<p style="font-size:20px">{response.response}</p>'))
```

In the recipe's run, the log showed `Retrieval entering Toronto: ReActAgent` and then `Action: vector_tool`. The agent answered that Toronto's 2021 population was 2,794,356. The answer text is read from `response.response`.